**Designing an error handler for Claude Tag API calls**

An error handler that records only the HTTP status of a failed Claude Tag API call loses information that you may need later. The response body can hold a specific cause in `error.details.error_code`, which helps with fixing the problem yourself. It also holds the value to quote if you escalate to support: `request_id`. Have the handler keep both. This API is a beta feature for Claude Enterprise organizations only.